**Timeline: Synchronization Attributes over a Repository Marketplace's Life**

This illustrative sequence follows a plugin marketplace synchronized from a Git repository, as seen through the `anthropic_beta_plugin_marketplace` data source in the Anthropic Terraform provider. Three attributes are tracked. `sync_status` is the outcome of the most recent synchronization, `last_sync_ended_at` is the RFC 3339 time at which the most recent attempt to finish did so, and `last_sync_read_sha` is the commit read by the last attempt that reached the repository.

**Creation.** No synchronization has been attempted. `sync_status` and `last_sync_read_sha` are null, while `last_sync_ended_at` shows when the marketplace was created.

**First attempt ends in `failed_auth`.** `last_sync_ended_at` moves to this attempt's end, since it records finished attempts regardless of outcome. `last_sync_read_sha` is left unchanged and remains null.

**Second attempt reads commit A and ends in `success`.** `last_sync_read_sha` now holds commit A.

**Third attempt reads commit B, but the content is not accepted.** `last_sync_read_sha` still advances to commit B, because acceptance is not a condition for updating it.

**Fourth attempt ends in `failed_transient`.** The end time updates again, and `last_sync_read_sha` stays at commit B.

The full set of named `sync_status` values is `success`, `in_progress`, `failed_content`, `failed_transient`, `failed_auth` and `failed_limits`. A status that the API does not yet name is returned as stored, as is also the case for the `source` and `default_installation_preference` attributes.

None of these stages applies to a `manual` marketplace, whose Plugins are uploaded. Its `sync_status` is always null, and both `last_sync_` attributes are null for any marketplace not synchronized from a repository.